A sprint plan at a ferry operator allots zero hours to securing the new private route between Claude and its timetable tools. The ticket's reasoning is that the vendor's design handles it.

The route is an MCP tunnel on Claude Platform, in research preview, and the ticket is partly right. The tunnel architecture comes with strong defaults: outbound-only connectivity, end-to-end encryption and IP validation. Overall security of the tunnel stack also depends on how the operator configures and runs it.

Several tasks therefore belong in the ferry team's plan. They include requiring OAuth on every MCP server, narrowing `upstream.allowed_ips` to the smallest CIDR ranges that cover those servers, enabling SSO, alerting on logs, rotating the server certificate and tunnel token, pinning images by SHA-256 digest, and protecting credentials at rest.